**I'm reading the self-test's edited replay response by hand. Which values tell me the preserved-thinking check caught the change?**

Look at `input_transformations`. In the `drop_block_probe.py` self-test, which sends the `thinking-binding-controls-2026-08-01` beta, the last request replays a minted thinking block after rewriting the first user message. You should find exactly one entry, `{"type": "thinking_dropped", ...}`, carrying `reason: "prefix_binding_mismatch"`. That reason means the conversation before the block no longer matches what its signature recorded. On the Claude API there is a second signal: the diagnosis header should name `pattern=first_message_rewritten`, which describes the edit the probe made. These expectations apply to the default mode; under `--mode error` the same request returns a 400.